A nightly job on Keiko's build server has Claude Code read a few files, edit them, and run one command. She wants that run stripped down to the essentials, and it is easier for her to change the job's environment than its command line.

Setting `CLAUDE_CODE_SIMPLE` to `1` does this and is equivalent to passing the `--bare` flag. Claude Code then runs with a minimal system prompt and the Bash, file read, and file edit tools. MCP tools from `--mcp-config` are still available, so a tool server she passes with that flag keeps working.

Authentication needs attention. For the Anthropic API in this mode, she sets `ANTHROPIC_API_KEY` in the environment or supplies an `apiKeyHelper` in `--settings`.

```bash
export CLAUDE_CODE_SIMPLE=1
export ANTHROPIC_API_KEY="your-key"
claude
```